A job such as reviewing dozens of separate modules divides naturally into pieces. In Claude Managed Agents, the session's agent can write a program that runs many agents in the background and then combines what they produce. Programs of that kind are dynamic workflows. They fall under a wider capability that also lets the agent pass work to subagents and consult an advisor model, and that capability is named multiagent orchestration.